**Q: I'm about to write a parser for Claude API replies. What does a successful response from the messages endpoint look like at the top level?**

A successful call (HTTP 200) to the Claude Messages API, `POST /v1/messages`, returns a single JSON object. In Anthropic's example response, `"type"` is `"message"` and `"role"` is `"assistant"`, and there are eleven top-level fields: `id`, `container`, `content`, `diagnostics`, `model`, `role`, `stop_details`, `stop_reason`, `stop_sequence`, `type` and `usage`. The example `id` starts with `msg_`. Here is an excerpt with `container`, `content` and `usage` left out:

```json
{
  "id": "msg_013Zva2CMHLNnXjNJJKqJ2EF",
  "diagnostics": null,
  "model": "claude-opus-5-5",
  "role": "assistant",
  "stop_details": null,
  "stop_reason": "end_turn",
  "stop_sequence": null,
  "type": "message"
}
```

Of the omitted fields, `content` is an array holding the reply, while `container` and `usage` are nested objects.